A new hire inherits a crop-disease advice service on Azure, along with an app registration created years ago by someone who has left. Before writing Claude access settings, she needs to know which token format Microsoft Entra will produce for it.

Workload Identity Federation exchanges an Entra token for an Anthropic access token, and several settings depend on the token version. The app registration that represents the Claude API audience controls that version. When it sets `api.requestedAccessTokenVersion: 2`, Entra issues v2.0 tokens. When a reused registration leaves `requestedAccessTokenVersion` unset, Entra issues v1.0 tokens.

To find out, decode a sample token and read its `ver` claim. A value of `1.0` changes four things: the issuer URL, the **Token issuer** choice in the Claude Console's **Connect workload** wizard, the federation rule's `audience`, and the claim holding the caller's client ID (`appid` in place of `azp`).